The no-eval lever order for cutting the cost of a Claude-powered app has seven positions:

1. Caching
2. Input trim
3. Agent-loop hygiene
4. Output
5. Batch
6. Effort
7. Model

This sequence applies only when the app has no eval to measure quality against. The model sits in seventh place because swapping it without a quality measurement is the riskiest of the changes. An app that does have an eval follows a different order, in which model and effort are explored early.